While a bike-share agent's demand forecast runs in the background, Claude returns one response with two calls: a quick lookup of a dock's free slots and a request to pause for the forecast. The lookup finishes instantly, yet the loop sits on it for minutes until the pause ends.

The rule for async tools on the Claude API, on models that support them, is not to hold a call to the wait tool when the same response calls another tool. Holding means leaving `wait` unanswered for a while. Because a single message answers all of a response's calls, holding would delay the lookup's first result. The rule also covers a server tool call or an MCP connector call that has no result.

The loop should reply now with both `tool_result` blocks. With the forecast still running and no late result, the recommended wait answer is `No news. The wait ended after 0 seconds.`